**`%LOCALAPPDATA%\` in `sshClientPath`**

In Claude Desktop on 3P, `sshClientPath` names the OpenSSH program that the app runs for SSH sessions. On Windows its value may begin with `%LOCALAPPDATA%\` when `sshTransport`, the key that selects the SSH connection engine, is set to `system-openssh`. Device management has to set a path of this form as a plain string. Organizations that use the Admin Console cannot use a path that starts this way.